When a user wants click-to-dial, or wants to launch an SMS, from an external user interface, the Zoom plugin in Anthropic's knowledge-work-plugins repository routes that need to URI schemes. Its Zoom Phone reference skill, `build-zoom-phone-integration`, gives the two schemes for this case in its routing guardrail: `zoomphonecall://` and `zoomphonesms://`.